A few heavy users are hammering the search endpoint of Omar's recipe API. His first draft of a request reads "add some throttling," which leaves every number undecided.

Omar plans to run the task in a Claude Code cloud session, where Claude Code works on his GitHub repository on cloud infrastructure without active supervision. An effective prompt there lists concrete requirements and asks for tests first, an approach called test-driven development (TDD):

```
Add rate limiting to the /api/search endpoint.

The rate limiter should:
- Allow 100 requests per minute per API key
- Return 429 status when limit exceeded
- Reset limits after 60 seconds
- Track different API keys independently

Use a TDD approach: write comprehensive tests first, then implement the rate limiting logic to pass them.
```

Each line describes behavior that a test can check. The tests give Claude clear validation criteria, catch issues, and guide iteration toward a working solution, so Omar doesn't need to monitor progress.